**Usage credits as a requirement for Claude Code fast mode**

Usage credits let a Claude subscription bill beyond its included usage, and Claude Code fast mode depends on them for Pro, Max, Ultra, Team, and Enterprise plans. While credits are off, `/fast` responds with "Fast mode requires usage credits". Once they are on, fast mode, the faster configuration with higher per-token pricing, draws from those credits directly. That holds even when the plan still has included usage left.